A user saying yes does not directly start a custom tool in the TypeScript reference loop for Claude Managed Agents (beta). The answer first travels to the session as `{ type: "user.tool_confirmation", tool_use_id: call.id, result: "allow" }`, or with `"deny"`. The loop waits for that event to come back as processed, because the server may still discard one that is merely queued. The field that separates the two cases, and so gates the `run` step that executes the tool, is `processed_at`:

```typescript
if (event.processed_at) {
  seen.add(event.id);
} else if (event.type === "user.tool_confirmation") {
  return;
}
```